Seven Opus, four Sonnet and two Haiku model IDs are supported for running agent-written multi-agent programs in Claude Managed Agents (beta). The Haiku pair is `claude-haiku-4-5-20251001` and `claude-haiku-5-5`. The Sonnet IDs are `claude-sonnet-4-6`, `claude-sonnet-5`, `claude-sonnet-5-5`, and `claude-sonnet-5-6`. For Opus they are `claude-opus-4-5-20251101`, `claude-opus-4-6`, `claude-opus-4-7`, `claude-opus-4-8`, `claude-opus-5`, `claude-opus-5-5`, and `claude-opus-5-6`. Some Fable and Mythos models also qualify. The executions that these models are supported for are called workflow runs.